The Compliance API gives code read access to a Claude organization's activity records. In Claude Enterprise, where people use Claude apps such as claude.ai, its reach is wider: it reads chats and files as well. In a Claude Console organization, which is for building with the Claude API, a Console Admin API key created after the Compliance API is turned on can read activity records through it.